Sending a user the same notification twice is a risk when Claude Managed Agents (beta) delivers one webhook event more than once. To prevent it, remember an identifier that stays constant across all delivery attempts of an event and differs between events. A value you have already seen marks a retry, which is safe to throw away. That identifier is available in two places with the same value: the `webhook-id` header and the payload's top-level `id`, read as `event.id`.